Most of Aisha's competitor reports come back complete, but a long one stopped partway. Her script, which lets Claude look things up online, saved the unfinished text as though it were done. In the response she finds `stop_reason` set to `pause_turn`.

This is behavior the web search tool in the Messages API allows for. Claude usually does all its searching in one request, but the API can pause a long-running turn, and `pause_turn` signals that pause.

To resume, Aisha's code takes these steps:

1. Take the `content` of the paused response.
2. Send it back to the API as an assistant message.
3. Include the same tools as in the earlier request, including the `web_search` entry.

Claude then continues the turn. Adding this check to her script lets long reports reach their finished answer.